Anything's AI agent, built on Claude and the Claude Agent SDK (tools for building agents on top of Claude Code), handles entire product-building workflows end to end. It does not stop at isolated code snippets. According to Anthropic's case study on the startup, the agent covers the full build: databases, backend logic, mobile deployment, App Store submission and payments. The case study names this scope as what distinguishes Anything from simpler code-generation tools.